Plugins are the packaging layer of Claude Code. A plugin bundles skills, hooks, subagents, and MCP servers into one installable unit. There are two reasons to make one: reusing the same setup across multiple repositories, and distributing that setup to other people through a marketplace. The usual trigger arrives when a second repository needs the configuration you already built.